**Am I right that the Ultipa MCP server lets Claude actually change instances, not just look at them?**

You are right. The Ultipa MCP (Model Context Protocol) server listed in the Claude marketplace includes a set of tools for creating and operating instances. `create_instance` makes a new one and `rename_instance` changes its name. For controlling whether it runs, there are `pause_instance`, `resume_instance`, and `restart_instance`. `upgrade_version` handles version upgrades, and `delete_instance` removes an instance. The set also includes `wait_for_instance_status`, whose name indicates that it waits for an instance to reach a given status.